**The `caller` field and async tools**

The `caller` field on a `tool_use` block matters when programmatic tool calling is used with async tools in the Claude Messages API. If `caller` names code execution, Claude's code made the call. Such a call can't be async, so answer it with a final result. A late result of another call, meaning an async result for a call made earlier, can go in the same message.